During a dependency audit, an engineer on a freight-quoting bot finds that its Claude Sonnet 4.6 requests send an extra header so the model reasons between rate lookups. He asks whether it still does anything and whether new code should copy it.

The header is `interleaved-thinking-2025-05-14`, a Claude API beta header. It turns on interleaved thinking (thinking between tool calls) for manual extended thinking, the legacy mode configured as `thinking: {"type": "enabled", "budget_tokens": N}`. On Claude Sonnet 4.6 (`claude-sonnet-4-6`) the header still works, but it is deprecated for that model.

Claude Sonnet 4.6 also supports adaptive thinking, in which Claude determines when and how much to think. Setting `thinking: {"type": "adaptive"}` makes interleaving automatic, so the bot can get reasoning between lookups without relying on the deprecated header.